The Verification Portal (https://portal.anthropic.com) is where an internal organization for staff use of Claude is created or linked for Enterprise Frontier Safeguards (EFS, in beta). Select the organization that carries your customers' traffic. Then go to **Programs** and follow the setup steps on the **Enterprise Frontier Safeguards** card. The link between the two organizations can't be undone, and the internal organization shouldn't be used to open the portal before it is linked.